It is the last day of the month, and Tomás, a staff accountant, sees that a client's ledger shows fewer bills than he expected. Some bills in Ramp have not arrived in the books, and he needs to know what is holding up each one.

The NumbersGame Ramp plugin for Claude, which lets accounting firms read a client's Ramp business, answers this question. Tomás can ask Claude, "What hasn't reached the books yet, and why?" The answer covers bills not yet synced to QuickBooks or Xero, each with its blocker, meaning the reason it is stuck. The blockers are:

- missing coding
- a pending approval
- a vendor not mapped
- entity Bill Pay accounts not set

The plugin is read-only, so it reports these blockers without fixing them, and Ramp's own accounting sync still does the syncing.